An HR director notices that a new software subscription includes a promise not to recruit the vendor's staff. The contract is under California law, and she asks counsel whether the promise would bind anyone.

Clauses of this kind are non-solicits, and the saas-msa-review skill in the commercial-legal plugin of Anthropic's claude-for-legal repository covers them in its jurisdiction delta check, a comparison of the team's playbook with the contract's actual governing law. The skill lists non-solicits and non-competes as unenforceable in California, citing Bus. & Prof. Code §16600. It describes them as restricted in many EU jurisdictions and enforceable with limitations elsewhere. The item is marked `[jurisdiction — verify]`, so it is a point for a lawyer to confirm and not a settled conclusion. If the playbook prefers such a clause, the skill tells Claude to flag the conflict with the governing law under the same tag.